**Q: Why can't I use a Node builtin wherever I like in anthropic-sdk-typescript, even behind a lazy import?**

The SDK runs on Node, Deno, Bun, edge runtimes, and in browsers. The repository's contributor guide, CLAUDE.md, explains that bundlers follow every statically resolvable import, including a lazy `import('./relative/path')`, and that a `node:` builtin in the resulting chunk fails a browser build. Code that references a Node builtin therefore lives in a module named `node.ts`, which the package.json `browser` field swaps for a shim. Everything else in `src/` is runtime-agnostic, and eslint enforces this. An `import type` of a builtin is fine anywhere, because types are erased.